**Running a project that needs containers or a database in the cloud**

When a repository depends on containerized services, a Claude Code cloud session can run them with its pre-installed docker, dockerd, and docker compose. Tests that need Postgres or Redis can use PostgreSQL 16 and Redis 7.0, which are on the VM but stay stopped until Claude is asked to start them. Everyday shell work needs no installation either, since cloud sessions carry git, gh, jq, yq, ripgrep, tmux, vim, and nano.